For months, a data engineer has pasted her repository's conventions at the top of every prompt that her Python script sends to Claude. The conventions already exist in the project's CLAUDE.md file, so she is maintaining two copies. She also wants the script to start from the prompt the Claude Code CLI uses.

With the Python Claude Agent SDK, both needs go into `ClaudeAgentOptions`. The `claude_code` preset is Claude Code's coding-agent system prompt, and `setting_sources=["project"]` makes the SDK read the project-level CLAUDE.md and inject it into the conversation.

```python
import asyncio
from claude_agent_sdk import query, ClaudeAgentOptions

async def main():
    async for message in query(
        prompt="Add a loader for the daily sales file",
        options=ClaudeAgentOptions(
            system_prompt={"type": "preset", "preset": "claude_code"},
            setting_sources=["project"],
        ),
    ):
        print(message)

asyncio.run(main())
```

The pasted block can then be removed from her prompts.